**With canva-creator, `DESIGN_NOT_FOUND` just means I passed a bad design ID, right?**

Yes. The Canva Connect API reference in the canva-creator skill, part of Anthropic's small-business plugin, defines `DESIGN_NOT_FOUND` as a wrong design ID. Its fix is to re-list the designs and confirm the ID. The reference shows this call for listing designs by name:

```
GET /designs?ownership=any&query={template name}
```

A design ID is the value that a call like `POST /exports` takes in its `design_id` field. After a successful Enterprise autofill job, the ID to use for export comes back as `result.design.id`.